# How to remove a leaked secret from a Managed Agents memory's history

Overwriting a memory in a Claude Managed Agents memory store (beta) leaves its earlier text in place, because every change creates an immutable memory version (`memver_...`). Redaction scrubs the content from a historical version and keeps the record of who did what and when. It exists for compliance work: removing leaked secrets or PII, or fulfilling user deletion requests. In the Python SDK steps below, `client` is the SDK client, `store` is the memory store and `mem` is the affected memory.

**1. Move the head forward.** The newest version of a live memory, its head, cannot be redacted. Write clean text first, or delete the memory, so that the offending version becomes history.

```python
client.beta.memory_stores.memories.update(
    memory_id=mem.id,
    memory_store_id=store.id,
    content="CORRECTED: Always use 2-space indentation.",
    precondition={"type": "content_sha256", "content_sha256": mem.content_sha256},
)
```

**2. List that memory's history.** Results arrive newest first, and `memory_id` narrows the store's history to one memory. Each entry has an `id` and an `operation`.

```python
versions = client.beta.memory_stores.memory_versions.list(
    store.id,
    memory_id=mem.id,
)
for version in versions:
    print(f"{version.id}: {version.operation}")

version_id = versions.data[1].id
```

**3. Confirm what the version holds.** Retrieval returns the list fields plus the full `content`.

```python
version = client.beta.memory_stores.memory_versions.retrieve(
    version_id,
    memory_store_id=store.id,
)
print(version.content)
```

**4. Redact it.**

```python
client.beta.memory_stores.memory_versions.redact(
    version_id,
    memory_store_id=store.id,
)
```

The redact call names one version, so repeat steps 3 and 4 for any older version that also contains the secret.

Code that sets beta headers by hand sends `agent-memory-2026-07-22` on these calls, except on Amazon Bedrock, where memory store requests use `managed-agents-2026-04-01`. On the platforms that use `agent-memory-2026-07-22`, sending both headers returns a `400` error.